The binder-gauntlet back-tests page from Anthropic computes each reference protein's absorbance at 280 nm (A280) for a 1 mg/ml solution from its tryptophan (Trp) and tyrosine (Tyr) content. Every reference in the panel has at least one Trp or Tyr; the weakest absorber, the anti-HER2 DARPin, gives 0.23. De novo helical designs often contain neither residue, and routine A280 concentration measurement then does not work. The page calls the gap "trivial to design out at round one and a nuisance to discover at expression."